A shell may have `ANTHROPIC_API_KEY`, `ANTHROPIC_AUTH_TOKEN` or `ANTHROPIC_BASE_URL` exported while the developer wants one Anthropic CLI request to use a saved profile. Version 2.17.0 and later of `ant` can disregard all three variables for that request. A missing or logged-out profile then causes a failure, except when `--api-key-stdin` or `--auth-token-stdin` supplies a credential. The flag with this behavior is `--profile <name>`.